A pull request at a knitting-pattern marketplace adds a list headed "things our coding assistant can't do," copied from code.claude.com/docs/en/zero-data-retention. The reviewer notices that the team has no Claude Enterprise plan. Everyone runs Claude Code with pay-as-you-go API keys from a Commercial organization.

The list came from the wrong place for this team. That address describes zero data retention (ZDR) for Claude Code on Claude Enterprise and applies to Claude Enterprise organizations only. It does not describe Legacy ZDR, the Claude API arrangement under which prompts and responses are not stored at rest after the response is returned, apart from legal and misuse exceptions. Legacy ZDR is what covers Claude Code used with a Commercial organization's pay-as-you-go keys, provided the organization has that arrangement. The reviewer asks the author to drop the list and confirm the arrangement through the contract terms or the Anthropic account representative.